Keeping a leftover call away from the browser means keeping it away from the driver too. In Anthropic's Python example of running Claude's beta browser toolset without the tool runner, a call that follows a failed one is answered with a hand-built five-field dict:

```python
results.append(
    {
        "type": "tool_result",
        "tool_use_id": call.id,
        "toolset_name": call.toolset_name,
        "content": "Not executed: an earlier action in this turn failed.",
        "is_error": True,
    }
)
continue
```

The `continue` jumps to the next call, so this one is never passed to `browser.tool_result` (`browser.toolResult` in the TypeScript SDK).